Luis is puzzled. Claude Desktop refuses his server's SSH host key, but `ssh` in a terminal goes straight to a password prompt with no question about the key.

When `ssh` logs in or asks for a password this way, he shouldn't enter a password. He should check the keys that `ssh` already trusts by rerunning the same command with `-v -S none` added, again entering no password:

```bash
ssh -v -S none devbox
```

In the output, a `Server host key:` line shows a fingerprint, and the next `Host '<name>' is known` line names the machine that it belongs to. Luis compares each fingerprint with that machine's own.

If a jump host, a machine between his computer and the server, has no `Server host key:` line, he also runs `ssh -v -S none <jump host>` and compares that fingerprint in the same way.